Plus AI MCP, a plugin for creating and editing PowerPoint decks from Claude, illustrates its typical uses with three example requests on its marketplace listing. One builds a deck from a template: "Use my PowerPoint template to create a presentation on the history of ChatGPT." Another seeks alternatives for one slide: "Give me three design-forward versions of slide 3." The third revises existing work: "Update this sales deck based on my call notes with ACME Corp."